`Assets - Liabilities - Equity = 0` is the test that closes the balance sheet, and the items it subtracts come from supporting schedules. The debt schedule provides both the Current Portion of Debt (a current liability) and Long-Term Debt. Accounts Payable, the other current liability, is taken from the working capital schedule. On the equity side sit Common Stock and Retained Earnings, the latter fed by the retained earnings schedule. Anthropic sets out this arrangement in the formula reference of the 3-statement-model skill, part of the model-builder plugin in anthropics/financial-services.